**A first scripted valuation model**

A junior banker learning Python wants a minimal pattern for a workbook with one sheet of assumptions and another that calculates from them. The xlsx-author skill, in the earnings-reviewer plugin of Anthropic's financial-services repository, gives Claude this `openpyxl` example for producing an Excel file with no Office app open:

```python
from openpyxl import Workbook
from openpyxl.styles import Font, PatternFill

wb = Workbook()
ws = wb.active; ws.title = "Inputs"
ws["B2"] = "Revenue"; ws["C2"] = 1_250_000_000
ws["C2"].font = Font(color="0000FF")           # blue = hardcoded input
calc = wb.create_sheet("DCF")
calc["C5"] = "=Inputs!C2*(1+Inputs!C3)"        # black = formula
wb.save("./out/model.xlsx")
```

The active sheet is renamed "Inputs" through `ws.title`, and `wb.create_sheet("DCF")` adds the calculation sheet. The formula is written as a string that points back to Inputs. Revenue is typed in directly, so `Font(color="0000FF")` turns it blue. The last line saves to `./out/model.xlsx`.